A bookkeeper is building a skill that turns receipts into a monthly spreadsheet. Her test prompts have just been launched, and she wonders whether anything useful can happen before the results come back.

The skill-creator skill, in Anthropic's claude-plugins-official GitHub repository, treats this wait as working time. It tells Claude not to sit idle while test runs are in progress but to draft quantitative assertions for each test case and explain them to the user. An assertion is a check that a run's output is later graded against as pass or fail. Test cases are first saved to `evals/evals.json` with their prompts and without assertions, so this is the point where the checks get written.

If the bookkeeper's `evals/evals.json` already contains assertions, Claude is instead told to review them and explain what they check.